Holding a Ruby program until its Claude API Message Batch is done takes a status check once a minute. Each check fetches the batch again by ID with `client.messages.batches.retrieve` and compares `processing_status` with `:ended`. The comparison has to use the Symbol, since the String `"ended"` never matches and the wait would not stop. Reading the results follows the loop.

```ruby
sleep 60 until client.messages.batches.retrieve(batch.id).processing_status == :ended

client.messages.batches.results_streaming(batch.id).each do |entry|
  puts entry.custom_id
end
```